In the Engineering plugin of Anthropic's knowledge-work-plugins repository, the code-review skill has a standalone mode, labelled "always works", that needs no connected tools. The user pastes a diff, gives a pull request URL or points to files. The skill then runs a security audit (OWASP top 10, injection, auth), a performance review (N+1, memory leaks, complexity), correctness checks (edge cases, error handling, race conditions) and style checks (naming, structure, readability). Its suggestions are meant to be actionable and come with code examples.